`ultrathink` is a keyword that, since Claude Code 2.1.311, runs its turn at xhigh effort when used in the interactive terminal. This applies on Opus 5.5, Sonnet 5.5, Haiku 5.5 and Fable 5.1 through Anthropic's API. If it is typed while Claude is working, it raises the effort for the rest of that turn. The `ultrathink` rainbow now shows only where the keyword can raise effort, and it does not show when the word is quoted or forms part of a file path.